`session_id` is the only path parameter of List Session Resources, a beta endpoint of the Claude API for Managed Agents sessions. Its type is string. The value identifies the session whose resources come back in the response, and it sits between `/v1/sessions/` and `/resources` in the URL:

```
GET /v1/sessions/{session_id}/resources
```